**Our company gets Claude through Amazon Bedrock. Can I still hook Claude Code up to Chrome?**

Not through Bedrock. The Claude Code integration with the Claude in Chrome browser extension is unsupported on third-party providers like Amazon Bedrock, Google Cloud's Agent Platform, or Microsoft Foundry, so moving between those three wouldn't help.

If a provider like that is your only route to Claude, you need a separate claude.ai account to use browser automation. The integration requires a direct Anthropic plan, meaning Pro, Max, Ultra, Team, or Enterprise, and you must sign in to Claude Code with `/login`. Switching to an API key isn't a workaround, since API key authentication is also unsupported for the Chrome integration.